**Q: I just started reading the prospect skill in the Common Room plugin. Is there one concept I need to get right before anything else?**

Yes: the difference between its two object types. The Common Room plugin is a partner-built plugin in the GitHub repository anthropics/knowledge-work-plugins, and its prospect skill includes a Common Room Prospector usage guide. That guide separates `ProspectorCompany`, meaning net-new companies, from `Organization`, meaning accounts already in Common Room. It labels the distinction "Critical" and says never to conflate the two. The reason it gives is practical: the two types have different fields and different filter sets, so what you can see and filter on for one type does not always exist for the other.